# Four ways earlier reasoning can disappear from a Claude Fable 5.2 or Claude Mythos 5.2 conversation

A conversation carries its reasoning forward in `thinking` blocks, and on Claude Fable 5.2 your code returns each of them unchanged on every turn, even the empty ones. The Messages API may still discard blocks in the following situations.

**A handoff to Claude Fable 5.** The older model can't read what Claude Fable 5.2 wrote. After a router switch or fallback, the API drops those blocks, the request succeeds, and Claude Fable 5 works without them. The dropped input tokens aren't billed.

**A step back to Claude Mythos 5.** Blocks from Claude Mythos 5.2 are unreadable to Claude Mythos 5, so they are dropped and the request still goes through. The upgrade direction is safe: moving from `claude-mythos-5` to `claude-mythos-5-2` retains prior reasoning.

**A replay under the wrong account.** Claude Fable 5.2 blocks produced by another account are dropped. Send each stored conversation through the account that created it or through one linked to that account.

**An opt-in after a history edit.** A Claude Fable 5.2 block is valid only against the `system` prompt, `tools` and messages that came before it. The `prefix_mismatch_behavior` setting decides what follows a mismatch. Under the default, `"error"`, the request fails with a 400 error. Under `"drop_block"`, which needs the `thinking-binding-controls-2026-08-01` beta header, the affected blocks are removed and the conversation continues without them. Use `"drop_block"` in production only while you repair the edit, because dropping blocks can raise output tokens. Watch the 400 errors in the first mode and the `input_transformations` entries in the second.